**My Claude responses keep drifting in layout from one call to the next. I've described the layout in words. Is there a more concrete trick?**

Yes: show Claude what you want. The prompting technique is called constraining with examples, and it means placing a sample of the desired output right in the prompt so Claude has something to follow. If you need a competitor profile, paste a sample profile with the fields you expect and ask Claude to produce its answer in that shape. It is one of several prompting techniques for making Claude's output more consistent. When your target is JSON that follows a schema, reach for structured outputs instead, unless you need more flexibility than a schema allows.